**"Revoke the token": the last step of MCP tunnel setup with a new token**

"Revoke the token" comes after setup passes for a Claude Enterprise MCP tunnel and you finish any install or procedure that setup interrupted. An Owner revokes each setup token obtained for this install under **Setup tokens**, unless it's already revoked. On Helm, delete any `tunnel-setup` Secret. Then check the tunnel's certificate authorities (CAs). Wait until the new certificate is served if setup added a CA or your procedure goes on to serve a new certificate; otherwise check now. Research preview tunnels need release 3.0.0 or later.